One-shot and few-shot prompting are the names for including one example or several in a prompt. Anthropic's article "Best practices for prompt engineering for 2026" says examples aren't always necessary and lists four cases where they help: the format is easier to show than describe, a specific tone or style is needed, the task involves subtle patterns or conventions, or simple instructions haven't produced consistent results. Its tip is to begin with a single example and add more only if the output still doesn't match what is needed.